**Q: What goes in rules.json for the TRES ERP rule skill, and how do I mark the fallback rule or a rule that drops spam?**

In the tres-erp-rule-suggestions skill of the TRES Finance plugin, `rules.json` is a JSON array of rules. Each has `name`, `conditions`, `accounts` and `is_ignore`. Under `conditions`, include only keys that have values, such as `tags`, or `asset_class` entries with `name` and `verification_status`.

`"is_default": true` marks the default rule, which the upsertRule mutation creates as `type: "DEFAULT"`. `is_ignore: true` marks an ignore rule, and transactions matching it are excluded from the journal:

```json
{
  "name": "Spam",
  "conditions": {
    "tags": ["SPAM"]
  },
  "accounts": {},
  "is_ignore": true
}
```